**Q: I believe Abo Fles lists entries that run both around tool calls and around conversation compaction. True?**

True. Under what's included, the Claude marketplace listing for the Abo Fles plugin names six such entries. Three concern tool calls: PreToolUse runs before a tool call, PostToolUse runs after a tool call, and PostToolUseFailure runs after a tool call fails. Two concern compaction: PreCompact runs before a conversation is compacted, and PostCompact runs after a conversation is compacted. The sixth is PermissionDenied, which appears by name only, with no description beside it.